The `output-300k-2026-03-24` header was introduced as a beta option on March 30, 2026. Including it raised the `max_tokens` cap to 300k. The raise applied to the Message Batches API and to two models, Claude Opus 4.6 and Claude Sonnet 4.6. Anthropic intended it for longer single-turn outputs and named three kinds of work: long-form content, structured data and large code generation tasks.